**Q: I assumed that once a pilot succeeds, AI upskilling is really a job for the IT and data teams. Does Anthropic's life sciences guide see it that way?**

No. Anthropic's Enterprise AI Transformation Guide for Life Sciences sets a much wider scope. It advises organizations to turn their pilots into a launchpad for AI upskilling, and it says that scaling success requires building deep AI capability across every role. The range it names runs from the C-suite to bench scientists, so senior executives and the researchers working at the lab bench both fall within it. This advice appears in Step 3 of the guide, "Scale impact," which deals with the move from successful pilots to organization-wide adoption.